Recorded test fixtures for a TypeScript chess-training agent on `claude-sonnet-5-6` don't match: after the first engine lookup, outgoing requests hold just the latest messages, although nobody asked for server-side history.

The SDK's beta tool runner uses a message thread by default. Message threads (beta, header `message-threads-2026-08-12`) keep the conversation on the server for a short time, so later requests send only new messages. A runner that creates its own thread also defaults to `continue_unthreaded`, meaning it carries on without `thread` after a `thread_unsupported_request` error, or when the first continue request after a replay returns `thread_not_found` again.

To get unthreaded requests for the fixtures, switch the default off when creating the runner:

```typescript
toolRunner({ ..., thread: false })
```

Python spells the same thing this way:

```python
tool_runner(..., thread=False)
```

The dots stand for the runner's other arguments.